A PDF form that is simple and clearly labeled does not need the longer visual process of matching fields to printed labels and filling them afterward. In the pdf-viewer plugin from anthropics/knowledge-work-plugins, such a form can be handled by asking the user for the values at the start, before the document is displayed. The view-pdf skill describes this shortcut as calling `display_pdf` with `elicit_form_inputs: true`.